**To keep the follow-up request small after a pause, can I trim Claude's partial answer and leave out `tools`?**

No on both counts. `pause_turn` means the Claude Messages API's server-tool loop reached its iteration limit, and completing the turn takes a new request built in a specific way:

1. Carry over the earlier messages.
2. Add the paused response's `content`, unchanged, as an `assistant` message.
3. Pass the same `tools` that the first request used.
4. Let that `assistant` message be the last one, with no user message following it.

When the response includes a `container`, its ID goes back too. These steps apply to requests without Resumable Messages. With that beta enabled, you continue a paused response using its resumption token.